**Checking a RevenueCat project's configuration at a glance**

To see how many apps, products, entitlements, and offerings a RevenueCat project has, along with health indicators for them, a developer working in Claude Code can ask for a quick configuration overview. The RevenueCat plugin for Claude Code, which manages RevenueCat in-app purchase backends, provides this overview through one of its four slash commands:

```
/rc:status
```